`env: { var: LLM_GATEWAY_KEY }` in `inference.credentials` only names the environment variable that holds a model gateway's key, so the variable still has to reach the self-hosted Claude Managed Agents server. In the Docker Compose stack, you pass it to the server yourself. On Kubernetes, you store the key under that name in the `cma-server-upstream` Secret (another name with `earlierNames: true`), and the server chart passes the variable to the servers.